Vendor and partner ecosystem and store technology readiness are two of the eight dimensions in the readiness matrix of Anthropic's Enterprise AI Transformation Guide for Retail. The first runs from limited integrations with manual data exchange (1-2), through connected key partners with some API access (3-4), to an open ecosystem with real-time supplier coordination (5-6). The second runs from legacy point-of-sale (POS) systems with limited connectivity (1-2), through modern POS with basic store analytics (3-4), to connected stores with real-time inventory and associate tools (5-6).